**Reading a List Models response in the Claude API (beta)**

An application that calls the Claude API can ask which models it may use. The beta List Models endpoint, `GET /v1/models`, answers with the available models, placing more recently released ones first.

```bash
curl https://api.anthropic.com/v1/models \
    -H 'anthropic-version: 2026-10-21' \
    -H "Authorization: Bearer $ANTHROPIC_API_KEY"
```

Three headers are defined for the endpoint, all optional: `anthropic-version`, `anthropic-beta` and `anthropic-workspace-id`.

The response's `data` field is an array of `BetaModelInfo` objects, one per model. Identity comes from three fields: `type`, whose value is always `"model"`; `id`, the unique identifier; and `display_name`, a name meant for people to read. Two numbers describe size. `max_input_tokens` is the largest input context window in tokens, while `max_tokens` is the highest value that the `max_tokens` parameter may take with that model. Either number may be `null`.

A model line is a family of related models, reported in the `line` field. Its values are `haiku`, `sonnet`, `opus`, `fable` and `mythos`, and more may be added. Claude Opus 4.5 and Claude Opus 4.6 both report `opus`. A model outside every line reports `null`, and the `id` should not be used to guess a line.

What a model can do is described by `capabilities`, an object that may itself be `null`. It maps capability names to support details that carry a `supported` boolean, and every known capability has a key. Among them, `batch` covers the Batch API, `citations` covers citation generation, `image_input` and `pdf_input` cover image and PDF content blocks, and `structured_outputs` covers structured output, JSON mode and strict tool schemas.